**Q: I'm new to administering Claude. Where do I read about how long data is kept, where the logs are, and who can see people's projects?**

Those questions match three governance topics that the Help Center documents for admins of a Claude organization. For data retention, read "Custom data retention controls." Audit logs are covered in "Access audit logs." The article "Project visibility and sharing" addresses your question about projects. You can reach all three from the Reference list on Claude Academy's "Set up and govern Claude" page, which gathers admin resources on identity, governance, spend, and enablement for rolling Claude out to an organization.